A Terraform apply can switch Claude on or off in Slack without the configuration asking for either. A Claude Tag channel that was stored as off comes on when that value is cleared, unless it inherits `false`, because on is the result when no settings level makes a choice. One stored as on goes off when it inherits `false`. Workspaces behave the same way under the Anthropic provider and the beta Claude Tag API for Claude Enterprise organizations. The trigger is leaving out `enabled`, so write `enabled = false` wherever Claude should stay off.